**claude-quickstarts/managed-agents**

claude-quickstarts/managed-agents is the directory in the GitHub repository anthropics/claude-quickstarts that holds full apps built on Claude Managed Agents, Anthropic's hosted runtime for stateful, tool-using agents. Among its apps are:

- the Slack and Linear bots
- the Sentry triage agent
- the road trip planner
- the MCP server
- the self-hosted sandbox variants

These are examples rather than a complete inventory. Notebook tutorials for Managed Agents are kept separately, in `managed_agents` within anthropics/claude-cookbooks.